Exchanging a Google identity token for a Claude API access token, and repeating that exchange over time, is work the Anthropic SDKs take on in Workload Identity Federation. A developer turns it on by supplying one option, and wherever that option takes a token provider, the provider should fetch a fresh identity token from Google Cloud's metadata server. Go code passes `option.WithFederationTokenProvider()`, Java uses `IdentityTokenConfig`, and Rust calls `.identity_token()`. The C# spelling is `IdentityTokenProvider`, PHP's is `identityProvider`, TypeScript's is `identityTokenProvider`, and Python's is `identity_token_provider`.